**The four cloud offerings of Claude**

Amazon Bedrock, Claude Platform on AWS, Claude Models on Google Cloud and Microsoft Foundry are the cloud offerings through which Claude is available. What they have in common is that a team keeps the account and the billing it already has. Two of the four are tied to AWS, one to Google Cloud and one to Azure, where Microsoft Foundry provides Azure-native endpoints.